**Ten Standard seats on Claude Team, billed month to month. That's $200, since it's $20 a seat, right?**

The $20 rate comes from Anthropic's annual billing example. In the monthly example for the Claude Team plan, a Standard seat is $25, so 10 Standard seats cost $250 ($25 × 10 seats). That amount is charged on the first day of the billing cycle, which is January 1 in the example. These are prices for US customers with taxes excluded, and prices and plans are subject to change at Anthropic's discretion. Pricing and currency also vary by region, so claude.ai/upgrade is the place to see the current figure for your location.